# Pipeline notes: what each stage catches with the Anthropic Terraform provider

A plan-then-apply pipeline catches some problems with the Anthropic provider early and others only at the end. These notes sort them by stage.

## Before the plan

On Claude Platform on AWS and Claude Models on Google Cloud (Anthropic managed), the provider block uses `workspace_id` in place of `organization_id`, and the workspace it names must exist ahead of `terraform plan`. Review permissions in the cloud's IAM, because IAM, not `workspace_id`, sets what the pipeline's cloud credentials can reach.

## At the plan

`deletion_protection` is a resource argument that blocks destruction and replacement. While it is on, a plan fails in three cases:

1. `terraform destroy` would destroy the resource.
2. A deleted resource block would destroy it.
3. A configuration change would replace it.

A plan that fails because it would destroy a protected resource leaves everything in place.

## Only at the apply

Forced replacements slip past the plan stage. Terraform doesn't tell the provider when a replacement comes from `-replace`, `replace_triggered_by` or a tainted resource, so a plan without errors can be followed by a failed apply. Resources that depend on the protected one can be destroyed before that apply stops. Reviewers should treat any forced replacement as blocked until protection has been turned off.

Service accounts add one more failure. When an `anthropic_service_account` with `create_before_destroy` is force-replaced, Terraform creates the new account while the old one is still unarchived. Two unarchived service accounts can't share a name, so the creation fails unless the replacing apply sets a different `name`.